Version 2.0 of Anthropic's Sales plugin keeps nine existing skill names working: `account-research`, `call-summary`, `forecast`, `call-prep`, `daily-briefing`, `draft-outreach`, `pipeline-review`, `competitive-intelligence` and `create-an-asset`. The names are unchanged, but the skills behind them were rebuilt on the new skills introduced in that version. The plugin is published in the anthropics/knowledge-work-plugins repository on GitHub.